**Which tools does the Tactiq plugin give Claude?**

The Claude marketplace listing for Tactiq, a plugin for searching, reading and summarising meeting transcripts and summaries from Google Meet, Zoom and Microsoft Teams, shows nine tools. Three have "transcript" in the name: `get_transcript`, `get_transcript_excerpts` and `expand_transcript_excerpt`. Another three are named for meetings themselves: `get_meeting`, `list_recent_meetings` and `search_meetings`. Two refer to meeting artifacts, `get_meeting_artifact` and `list_meeting_artifacts`, and the ninth is `get_generation_status`.